**Launch Radar: a triage agent for product counsel**

Launch Radar (`launch-radar`) is one of the Claude Managed Agent templates in Anthropic's GitHub repository anthropics/claude-for-legal. It runs a scheduled scan of the tracker where a product team records its launches, which can be Jira, Linear or Asana, and looks for launches that will likely need legal review in the next few weeks. Each launch is triaged against the product counsel's risk calibration. The output is a weekly radar memo that reports what's coming, what needs legal attention and what triggered a flag.

The template has the same source as the `launch-watcher` Claude Code plugin agent, and its directory is the Managed Agent cookbook for `POST /v1/agents`. The README describes it as a "cookbook, not a product" and states that it will not work out of the box. Four things come first: pointing the MCP connectors at the tracker, loading the risk calibration, setting the cadence and configuring where the memo goes.

A typical schedule is a weekly scan with a horizon of 4–6 weeks, and the default is weekly with 6 weeks. On-demand triage of a single ticket is also typical, for the moment when a product manager asks the product counsel "is this a problem?" The cadence is set in a scheduler such as cron, Temporal, Airflow or EventBridge rather than inside the agent, and the horizon is passed in the steering event sent to the agent.

The triage labels are routing decisions and do not amount to a legal review. "Needs review" means that a product counsel should look. "FYI" does not mean that the launch is fine, and "skip" does not clear it. The README advises reviewing the full radar, because the un-flagged items "are where you lose the ones you needed to see."